**Why role permissions in the Claude API carry different identifier fields**

Different targets are identified differently, so the entries returned by List RBAC Role Permissions (role-based access control, Claude Enterprise organizations only) vary in shape. A grant on an organization names it with the UUID `organization_id`. A grant on one connector has `connector_id`, to which a connector tool adds `tool_name` and a connector's OAuth scope adds `scope`. A grant on all connectors has no identifier. The tag that tells these apart is `type` (`organization`, `connector`, `connector_tool`, `connector_scope` or `all_connectors`) inside the tagged union `resource`.

```json
{ "type": "connector_tool", "connector_id": "<connector ID>", "tool_name": "<tool name>" }
```